**Q: Can I kick off a Claude Code routine on demand over HTTP? What URL, and is it stable?**

Yes. A routine is a saved prompt, repository and connector configuration in Claude Code on the web, and its HTTP entry point is the fire endpoint:

```http
POST https://api.anthropic.com/v1/claude_code/routines/{routine_id}/fire
```

A POST starts a new run of a routine that already exists, and the response gives you the ID and URL of the Claude Code session it created.

It is not stable. This is an experimental API, so the request and response shapes, the rate limits and the token semantics might all change. Calling it needs a claude.ai Pro, Max, Ultra, Team or Enterprise plan with Claude Code on the web enabled.